**Asking for small, tracked steps on a long project**

A nonprofit's developer gives Claude a sprawling assignment: modernize a volunteer scheduling site, including sign-ups, reminders and an admin view. The prompt names only the end goal. She wants to open the project at any moment and see what is finished and what comes next.

For long-horizon tasks, meaning work that runs over many steps or sessions, Anthropic's state management guidance for current Claude models says to emphasize incremental progress. Explicitly ask Claude to keep track of its progress and to focus on incremental work. This matches how Claude's latest models stay oriented across extended sessions: they make steady advances on a few things at a time instead of attempting everything at once.

She adds this to her prompt:

```text
Keep track of your progress in progress.txt and focus on incremental work.
```